**Two test runs, same missing capability**

A developer on a language-practice app copied sample code that sets a `thread` field, and wants it working on Claude Models on Google Cloud (Google managed). He suspects a beta header is involved, so he plans one test with `resumption-2026-10-08` and one without.

That header enables Resumable Messages, the beta feature that continues a paused turn with a resumption token, and the `thread` field belongs to message threads. The two tests won't settle anything, because message threads are unavailable on the Google managed platform with Resumable Messages on and equally unavailable with it off.

He should build the practice conversations without message threads. Whether to enable Resumable Messages is a separate choice, since it is available in beta on this platform and can still continue a long reply that paused with a token.